**Lecture notes: scratch paper for a token-by-token writer**

1. *The constraint.* A Claude model such as Claude Opus 5.6 (`claude-opus-5-6`) writes one token at a time, a token being a word or a piece of one. If there is no thinking step, the opening words already commit to an answer. Nothing comes earlier in which to test an idea or notice an error.

2. *The remedy.* Thinking works like scratch paper kept apart from the final answer. In it, Claude puts the problem in its own words, tries approaches, checks what they produce, and discards those that fail. The answer is written afterward from what survives.

3. *An illustration.* A $120 jacket is 25% off, the buyer has a $15 coupon, and tax is 8%. Which reduction should come first? A reply that begins with a verdict has not yet compared anything. With thinking, Claude calculates both orders in a thinking block: $75.00 when the discount goes first and $78.75 when the coupon goes first. A separate text block then recommends the discount first, for a total of $81.00.

4. *The limit.* Every input in that calculation came from the prompt. Thinking supplies no new facts, since Claude still works from the prompt, tool results and its training. If the model lacks a fact, put it in the prompt or return it from a tool.

5. *Where it pays off.* Work with several steps gains the most, and debugging, analysis and agent tasks are the typical cases.

*Discussion prompt.* Pick a task from your own Claude Platform project and count how many intermediate results it needs before the answer.